Marcus teaches at a private language school that recently gave its staff Claude accounts. He likes to know the terms of any tool he uses, and he has been searching for a contract between himself and Anthropic that covers this account.

The school is on a Team plan, so Marcus has a Claude for Work account. Claude for Work means an organization's Team or Enterprise plan. Use of an account on such a plan is governed by the agreement between Anthropic and the organization, which here is the school.

To learn the details of that agreement, Marcus should contact his Primary Owner, the person whom the school designated to manage members' Work accounts and their data. The same route applies to members of an Enterprise plan.